**The `mcp-gateway` service in the MCP Tunnels Compose file**

`mcp-gateway` runs Anthropic's MCP Gateway, the component that terminates inner TLS, validates upstream IPs and routes requests to your MCP servers. In the reference `docker-compose.yaml` for MCP Tunnels (private beta), it has two mounts, both read-only. The excerpt shows only the image and volumes:

```yaml
mcp-gateway:
  image: us-docker.pkg.dev/anthropic-public-registry/images/mcp-gateway@sha256:62ddf0897778c80997ca789189a8a0bd63df241659d661ff9d5b0e06b5ee1dcd
  volumes:
    - ./config/mcp-gateway.yaml:/etc/mcp-gateway/config.yaml:ro
    - ./tunnel-data:/data:ro
```